Mei tests her transit app from the terminal with the Claude Code CLI, where Claude reaches the iOS Simulator through computer use. She would like to answer email on the same Mac while the tests run.

Moving the work to Claude Code Desktop fits that goal. In the desktop app on macOS, Claude controls Apple's iOS Simulator directly, so computer use isn't needed and Mei can keep using her screen. The app appears in the iOS Simulator pane, a public beta feature that streams the simulated device live next to the conversation. The two routes differ in that one respect: the CLI goes through computer use to get to the simulator, and the desktop app has direct control. Mei opens the **Code** tab, starts a session on her project, and asks Claude to build and run the app in the simulator.